**Exec form and shell form for a plugin's Node script in Claude Code**

Exec form, selected by setting `args` on a Claude Code command hook, runs a Node script bundled with a plugin and passes the resolved script path as one argument with no quoting:

```json
{
  "type": "command",
  "command": "node",
  "args": ["${CLAUDE_PLUGIN_ROOT}/scripts/format.js", "--fix"]
}
```

Shell form, which omits `args`, can do the same job, but the placeholder must be quoted so that paths with spaces or special characters are handled:

```json
{
  "type": "command",
  "command": "node \"${CLAUDE_PLUGIN_ROOT}\"/scripts/format.js --fix"
}
```